Anthropic updates its pre-built Skills for the Claude API automatically, so a production application that needs stability should pin a specific version of each one. Skills are a beta feature that packages instructions, code and resources. User-defined custom Skills are versioned with epoch timestamps. Apart from the pinning advice for production, the setting that the October 14, 2025 Claude Cookbook tutorial recommends for Anthropic-managed skills is `"latest"`, as in this Anthropic Python SDK skill entry:

```python
{"type": "anthropic", "skill_id": "pptx", "version": "latest"}
```